**No Claude for Government administrator at a verified domain**

A Claude for Government tenant may have a verified domain while none of its tenant administrators has an address at one. Such a tenant is not ready to connect the agency's identity provider. The fix has an order: add an administrator by email address whose address is at a verified domain, have that person sign in, and only then connect. A verified domain and an administrator at one are both required for single sign-on.